**Are unlabeled rows a sign that my report is broken?**

*Most rows in my Claude cost report have a project or a tag value, but a few don't. I was about to file a bug. Should every row be attributed?*

Those rows are expected in the Usage and Cost Analytics API's reports by project and project tag, which are in beta under the header `analytics-usage-cost-2026-08-24`. They come in two kinds, and grouping one report by both project and project tag shows them separately:

1. Rows with no project ID. In that report, they carry no tag value either.
2. Rows that have a project ID but no tag value.

The first kind includes usage outside a project. The second holds usage in a project that had no value for the tag when the usage occurred.